**Product copy and the Anthropic text watermark**

*Q: We generate thousands of product descriptions through the Claude API, and the wording matters a lot to us. If the text is marked as AI-written, do sentences come out awkward or say something slightly different from what they should? Do we need an extra proofreading pass just for that?*

The watermark gives you no reason to add one. Anthropic's text watermark, the mark carried by text from supported Claude models, leaves three properties of the output unchanged: its meaning, its quality, and its readability. A watermarked product description says the same thing and reads as well as it otherwise would. Keep whatever editorial review you already run on generated copy, since the watermark adds no distortion for a reviewer to catch.